An architecture firm's founder is retiring next month. She created the credential behind the job that configures Claude for each new building project's Slack channel, and the developer has blocked out a weekend for an expected outage.

No outage will come from her departure. The job uses the Claude Tag API, a beta for Claude Enterprise organizations that changes and audits settings for Claude Tag, Claude working as a teammate in Slack. It authenticates with an Enterprise Admin API key, which the primary owner creates with the `read:claude_tag` scope, plus `write:claude_tag` for changes. Such a key belongs to the organization rather than to the individual who made it, so requests keep succeeding after that person leaves.

The same property calls for care: since an exit doesn't disable the key, it shouldn't be shared or checked into source control.